**Default state and visibility of the programmatic access switch**

**Set up programmatic access** starts in the off position in the Claude Console's **Create tunnel** flow for MCP tunnels (research preview on Claude Platform). It is displayed only to roles that can manage federation rules. Other roles get a notice in its place, and their tunnel stack, the software run in their network, uses the manual credential flow. All remaining creation steps are identical in both cases.